**I archived a couple of environments last week and now they're gone from my `GET /v1/environments` output. Did archiving wipe them out?**

Their absence from that list is the default behavior of the beta List Environments endpoint in the Claude API. The optional boolean query parameter `include_archived` defaults to false, which keeps archived environments out of the response. Set it to true and they are returned along with the others:

```bash
curl "https://api.anthropic.com/v1/environments?include_archived=true" \
    -H 'anthropic-version: 2026-10-21' \
    -H 'anthropic-beta: managed-agents-2026-04-01' \
    -H "Authorization: Bearer $ANTHROPIC_API_KEY"
```

Results remain paginated when you add this parameter, so follow `next_page` if the environments you want are not on the first page.